The QuickDesign UGC video pipeline requires an identity check on angle-shifted reference images, which are edits of the avatar image made with nano-banana-2 to show a new angle. The pipeline document explains that nano-banana-2 occasionally drifts the face on hard angle changes. If the face has drifted, the edit should be regenerated before it is sent to Seedance 2.0 reference-to-video to render the segment.